Pausing recording and erasing history are separate things in Anthropic's Compliance API, and switching the API off does only the first. Take an organization with six months of recorded activity events whose owner disables the API. All six months remain undeleted. From that moment nothing new is recorded, and this lasts until the API is re-enabled, with no way to recover the skipped activity. The record that behaves this way is the Activity Feed, served at `GET /v1/compliance/activities`.